You changed `inference.provider` on a self-hosted Claude Managed Agents server, restarted it, and now want evidence that the credential reached the server. Open the server log. With Amazon Bedrock as the provider, success reads `level=INFO msg="upstream credential resolved" provider=bedrock`. Model access is a separate question that this message leaves unanswered. If your account hasn't enabled a model that an agent names, you learn about it from a `session.error` on the first turn that calls that model.